**Reusing one Claude Code subagent in every project**

Work handed to a Claude Code subagent happens in a context window belonging to that subagent, whether you invoked it or Claude did. A definition in `.claude/agents/` applies to that one project. To have a subagent on hand in each project on your machine, keep the file format unchanged and save the definition in your home directory instead, under `~/.claude/agents/`.